"I've read the sign-in chapter three times and still can't tell what to send first," a junior developer tells his mentor. He has been asked to connect the team's app to a vendor's service, and the vendor's explanation of how to prove the app's identity has lost him.

Anthropic's guide "How to integrate APIs seamlessly" (October 27, 2025) recommends two steps for this. Paste the API documentation into Claude.ai, Claude's free web interface, and then ask specific questions about the authentication requirements. The guide says Claude breaks down OAuth2 flows, token refresh cycles and header requirements in plain language.

So the developer copies the vendor's authentication pages into Claude.ai and asks narrow questions, such as which headers each request requires. An example from the guide shows the style: "Why might OAuth tokens expire during multi-step checkout flows?"